**A short plugin list for contractors**

Nadia's publishing company offers five plugin marketplaces in Claude Desktop 3P. Freelance editors need only the one for editorial work, and the others just clutter their choices.

In the Enterprise Admin Console, she opens the permission policy (the group-specific settings) for the freelancers' group and clicks **Edit** next to **Plugin marketplaces**. There she clears the **Also include the organization’s marketplaces** checkbox. With it cleared, the group gets only the marketplaces in the policy.

The list suddenly fills up, which is expected. If the policy's list is empty when the checkbox is cleared, the console copies the organization-wide marketplaces into it. Nadia removes the four that the freelancers shouldn't get and keeps the editorial one. Had she left the checkbox selected, the group would get the policy's marketplaces plus the organization-wide list.